# Decision Guide: Common Situations in the Sentry Triage Quickstart

These cases come up while setting up or maintaining the Sentry triage quickstart, a scheduled Claude Managed Agent in the anthropics/claude-quickstarts repository.

**Claude reports the plugin's `sentry` server as unauthenticated.** Type `/mcp` in Claude Code and sign in. During guided setup, Sentry's Agent Plugin for Claude Code provides the authenticated MCP connection that Claude uses to list organizations and projects, so that it confirms the target with you instead of guessing.

**You want to change the agent's instructions or configuration.** Both sit in `agents/sentry-triage.md`: the prose is the system prompt and the frontmatter is the configuration. `setup.sh` passes this file to `ant apply` together with the environment, `environments/sentry-triage.yaml`, and the vault, `vaults/sentry-triage.yaml`.

**You have edited a file and want scheduled runs to use it.** Run `./agents/setup.sh` again. A re-run keeps the existing credential, publishes the edits as a new agent version and re-pins the deployment to that version.

**You are looking for the org and project slugs or the Sentry credential.** `setup.sh` stores the non-secret slugs in `sentry-config.json`, which is ignored. The credential is handled apart from the applied files, since `ant apply` never touches a secret; `setup.sh` calls `oauth_setup.py` afterward to create it.

**You are deciding whether to commit `claude-lock.json`.** This file holds the IDs of the agent, environment and vault that `ant apply` created, and `deploy.py` reads it. Commit it in a project of your own. The quickstart repository leaves it ignored because every reader creates separate resources.